**Where to ask for digests, stuck deals and call briefs**

A weekly pipeline digest, a look at stalled deals and a brief ahead of a call can all be requested from one place: the team's sales channel. The condition is that this channel shares the CRM connection used by the account's channel. With that connection present, Claude Tag, the @Claude added to team channels, takes all three kinds of request there.